**Where does a rule for the whole chat belong?**

A tutoring app wants Claude to use short sentences from the student's very first question onward. In the Messages API, the moment at which an instruction should take effect determines where it is sent. Because this one applies from the opening turn, it sits at the top level of the request, beside `model` and `messages`. The field's name is `system`. Ruby developers write `system_`, and C# and Go developers write `System`.

```json
{
  "model": "claude-opus-5-6",
  "max_tokens": 1024,
  "system": "Use short sentences.",
  "messages": [{"role": "user", "content": "Can you describe LLMs to me?"}]
}
```